**Q: Our company manages Claude Code through Anthropic's Enterprise Admin Console. I saved some hooks there a while ago. Will Claude Code pick those up, or only hooks created from now on?**

It applies the older ones too. Claude Code, Anthropic's agentic coding tool, added hooks in version 2.1.336 to the settings it applies from an organization managed in Anthropic's Enterprise Admin Console, and that change includes hooks already saved in the console. The same release added a status line to those organization-applied settings. From 2.1.336, then, both hooks and the status line are among the things a console-managed organization can have Claude Code apply.